"NDA triage at scale" is a legal use case in Claude Academy built on Claude Cowork. It shows a legal team how to have Claude screen each inbound non-disclosure agreement (NDA) against the team's own NDA playbook, the document that records the positions the team has already taken. NDAs that match those positions are marked cleared and routed for signature. Those that depart from the playbook produce a short list of exceptions, and only those exceptions reach counsel. Claude Academy lists it as a 10-minute use case.